**When the first scheduled post is not quite right**

The first result of a scheduled task may miss what you had in mind. The place to fix it is the thread under that post: say there what should change, and Claude learns from your reply and carries the adjustment into all later runs. Early feedback of this kind is what keeps people reading the posts instead of scrolling by. This is how you refine a routine, Claude Tag's term for recurring scheduled work.